**The dependency order of a Claude Enterprise rollout**

A Claude Enterprise deployment is planned as five connected decisions: Structure & Identity, Access, Governance, Spend and Visibility. They form a map with a direction. Structure comes first because it defines the groups that members belong to. The other decisions attach their settings to those groups, and Visibility reads across all of it.

Pluto, the example company in Claude Academy's Claude Enterprise deployment course, shows what a structure answer looks like. It runs one organization, with groups aligned with the org chart, a cross-unit Engineering group and a dedicated group named payments-eng. The single organization keeps all five of Pluto's business units in one rollout and one usage pool. The payments-eng group isolates the settings of the regulated function, Payments & Trust, so no second organization is needed.

That dedicated group also matters for permissions. Because the regulated function's members sit in their own group, Claude Enterprise's union rule gives them nothing broader than their own group's role.

The map has a second use once the settings are understood: it predicts what changes below a setting when that setting changes. Adding a group is a structural change, so it reaches the decisions downstream. Before anyone in a new group goes live, the group needs four things:

- a surface grant, stating which Claude products it can use (Access)
- a connector scope (Access)
- a spend cap (Spend)
- a dashboard filter (Visibility)